Deflating for overlap is the last of three steps in building a shortlist of Claude API cost levers. First, each savings ceiling (the most a lever could save) is computed unconditionally, as though no other lever existed. Second, the levers are ranked. Third, each ceiling is reduced by whatever it shares with the levers ranked above it. With that order followed, the shortlist can never sum to more than the bill.